The Enterprise Admin API key authorizes Bundle calls in the Claude Tag API. A Bundle is a named set of access that Claude uses in Slack. The key goes in `ANTHROPIC_API_KEY`, and its scopes decide what it can do: `read:claude_tag` permits reading, and `write:claude_tag` permits making changes. The API is in beta under the header `experimental-claude-tag-2026-10-21`, and it is limited to Claude Enterprise organizations.